An online secondhand bookshop is about to let Claude's scripts search its stock. The developer has budgeted a day to write a second parser, expecting requests from scripts to look different from the ones the existing handler already processes.

With programmatic tool calling on the Claude API (a supported model such as `claude-sonnet-5-6`, code execution tool `code_execution_20260120` or later), the block keeps the familiar `type`, `id`, `name` and `input` fields:

```json
{
  "type": "tool_use",
  "id": "toolu_def456",
  "name": "query_database",
  "input": { "sql": "<sql>" },
  "caller": { "type": "code_execution_20260120", "tool_id": "srvtoolu_abc123" }
}
```

What marks it as coming from code execution is `caller`, which reads `{"type": "direct"}` on a traditional call. The existing handler can still dispatch on `name` and read `input`. The reply needs care: it must include the paused response's container ID, and its user message may hold only `tool_result` blocks.